**Getting structured records without any function to run**

A museum's collections assistant wants the artist and year pulled from thousands of catalog entries. His prompt says "reply in JSON", and a pile of string cleanup follows. He skipped tools because he has nothing to execute.

Tools in the Claude API serve two purposes: workflows that run client-side tools and functions, and, more generally, any case where the model should produce a particular JSON structure. He can define a tool whose `input_schema`, a JSON schema, describes the record he wants, and place it in `tools` within each Message Batch request's `params`:

```json
{
  "name": "record_artwork",
  "description": "Record the artist and year of a catalog entry.",
  "input_schema": {
    "type": "object",
    "properties": {"artist": {"type": "string"}, "year": {"type": "string"}},
    "required": ["artist"]
  }
}
```

When the model returns a `tool_use` block, its `input` is the record. Returning a `tool_result` is optional.